**I grouped `/analytics/usage` by `actor` to replace `user_usage_report`, and now I see a null actor and entries that aren't people. What did I miss?**

You missed the actor type filter. An actor is the identity behind a request, and not every identity is a user. Grouping by `actor` alone in the Usage and Cost Analytics API (beta) also returns rows for non-user identities, plus an `actor: null` row that holds unattributed usage. To match the one-row-per-user output of the legacy Claude Enterprise `user_usage_report` and `user_cost_report` endpoints, send the grouping and the filter together:

```text
group_by[]=actor&actor_types[]=user_actor
```

The same pair works on `/analytics/usage` and on `/analytics/cost`.